**Getting a scheduled task to ask about a link**

There are two ways to make it possible for Claude to ask before fetching a page in a Cowork scheduled task on your computer. Replying in a run works for any run, from that reply onward. Starting the run yourself also works, using Run now. A run that merely starts on its schedule can't show the question. Some accounts have no web fetch prompt, and older Claude Desktop versions or tasks in the cloud may behave differently.